"Where does this tool get its idea of how a protocol should be laid out?" A medical writer at a contract research firm asks this before trusting the structure of a generated draft. For the clinical-trial-protocol skill in Anthropic's anthropics/healthcare GitHub repository, the answer is the skill's `assets/` directory. Any `.md` (markdown) files in that directory count as template files. Their purpose is to serve as a reference for protocol structure and for content guidance. The skill detects the available templates automatically and uses them dynamically, and any `.md` file in `assets/` qualifies rather than one fixed file name. The writer can therefore open the markdown files in `assets/` to see the reference that the skill, which generates protocols for medical devices or drugs, works from.